A workspace-level `guest_policy` change in the Claude Tag API (beta, Claude Enterprise organizations only) doesn't end any session at the moment it's stored. The setting controls what Claude does while a Slack guest is in a channel, and a channel that stores no policy of its own takes the nearest level's value. In a channel that inherits the workspace's policy, a session can end later, when it next receives a message.